An online bookstore's team has moved its review-summarizing service away from a long-lived secret for calling Claude. CI now has Workload Identity Federation, which supplies short-lived tokens, and developers sign in with `ant auth login`. The lead wants to be sure the old secret is really out of use.

Retiring a Claude API key takes two steps. First, unset `ANTHROPIC_API_KEY` everywhere the code runs, which for this team means laptops, CI jobs, and servers. As long as the variable is set somewhere, the Claude SDK and the `ant` CLI in that place keep using it and skip both CLI sign-in and Workload Identity Federation.

Second, ask the CLI which credential it has picked up:

```bash
ant auth status
```

The command reports the credential that the CLI now uses, so the lead can confirm the change in the environment where it runs.